**Q: I put our team conventions in a `CLAUDE.md` at the top of my plugin, assuming Claude Code would read it as context. Claude seems to ignore it. What did I miss?**

Claude Code doesn't load a `CLAUDE.md` that sits at a plugin's root, so those conventions never reach Claude through that file. Running `claude plugin validate` flags the problem with this warning:

```text
CLAUDE.md at the plugin root is not loaded as project context
```

The way to ship instructions in a plugin is a skill. Move the text into a `SKILL.md` in its own directory under `skills/`, such as `skills/conventions/SKILL.md`, and add a frontmatter `description` that says when the instructions apply, so Claude knows when to load them.